**Lint rules for a Workload Identity Federation configuration checker**

An internal tool can catch mistakes before a workload calls `POST /v1/oauth/token`, the endpoint where Workload Identity Federation (WIF) exchanges an identity provider's OIDC JWT for an Anthropic access token. These rules cover both hand-built JSON bodies and Anthropic SDK environment variables.

**Rule 1, error: a core field is missing.** Every body needs these four fields, and `grant_type` has exactly one valid value.

```json
{
  "grant_type": "urn:ietf:params:oauth:grant-type:jwt-bearer",
  "assertion": "<OIDC JWT>",
  "federation_rule_id": "fdrl_...",
  "organization_id": "<UUID>"
}
```

**Rule 2, error: no workspace for a multi-workspace rule.** If the federation rule is enabled for all workspaces or for more than one, the body needs `"workspace_id": "wrkspc_..."`, and an SDK environment needs `ANTHROPIC_WORKSPACE_ID`.

**Rule 3, pass: no workspace for a single-workspace rule.** The server selects the rule's sole enabled workspace when `workspace_id` is omitted.

**Rule 4, warning: the workspace value is `default`.** The literal still reaches the organization's Default Workspace, but it is deprecated in `workspace_id` and in `ANTHROPIC_WORKSPACE_ID`. Suggest that workspace's `wrkspc_...` ID.

**Rule 5, error: the service account differs from the rule's target.** The federation rule decides which service account the token acts as, and the caller cannot change it. A supplied `service_account_id` or `ANTHROPIC_SERVICE_ACCOUNT_ID` must be the `svac_...` ID of that target.

**Rule 6, pass: no service account is given.** Both the field and the variable are optional.

When the checker reports whether the SDK's direct environment-variable path will activate, it should leave `ANTHROPIC_SERVICE_ACCOUNT_ID` and `ANTHROPIC_WORKSPACE_ID` out of that test. Activation and Rule 2 are separate checks: the path can activate while a required workspace ID is still missing.